**Switching models mid-turn in headless and SDK sessions of Claude Code**

A model change no longer has to wait for the current turn to finish in Claude Code's headless or SDK sessions. Since version 2.1.212, the new model takes over at the very next model round-trip rather than at the start of the following turn. The control request handled this way is `set_model`.